**Three jobs, three types in MCP's input exchange**

For a Model Context Protocol (MCP) server to get more information in the middle of a client request, three things have to be expressed. The server must signal that it cannot finish yet, which is the role of `InputRequiredResult`. It lists what it wants from the client in `InputRequests`. The client returns its answers in `InputResponses`. Together these are the core types that the 2026-07-28 specification uses to implement the Multi Round-Trip Requests (MRTR) pattern.